Three supplier calls are booked for this week, and Chiara, a hotel's purchasing assistant, usually improvises her questions and remembers the important ones afterward. She already had Claude compare the linen-service proposals, so the material for better questions is in that conversation. A follow-up prompt turns it into a prep document for the meetings: "I'm meeting with each vendor this week. Based on what you found in the proposals, what questions should I ask? Focus on the unclear terms, the add-on costs, and anything that needs clarification before we commit." Claude draws on the unclear terms, missing information and potential concerns in the proposals. Chiara can use the resulting questions to negotiate better terms or clarify points before signing.